**Quoting long prompts in bash flags is driving me up the wall. Does Anthropic's `ant` tool take the request in a friendlier form?**

It does. `ant messages create` calls the Claude Messages API in two styles. For short requests, use `--model`, `--max-tokens` and one `--message` flag per message:

```bash
ant messages create \
  --model claude-opus-5-6 \
  --max-tokens 1024 \
  --message '{role: user, content: "Hello, Claude"}'
```

For longer ones, supply a YAML body with `model`, `max_tokens` and `messages` through a heredoc:

```bash
ant messages create <<'YAML'
model: claude-opus-5-6
max_tokens: 1024
messages:
  - role: user
    content: Can you describe LLMs to me?
YAML
```

Note the spelling difference: the flag is `--max-tokens` with a hyphen, while the YAML key is `max_tokens` with an underscore.